The Intuit QuickBooks plugin for Claude does more than help users catch up on their books. The Claude changelog entry of December 7, 2026 lists four further uses: managing bills, seeing which customers owe the user money, checking whether the user can cover payroll, and pulling a profit and loss or cash flow.